**Design note: storing settings history by product**

An internal dashboard groups organization setting changes by product. Its input is the `updates` array of `ClaudeOrganizationSettingsUpdated` activities from the Claude Compliance API (`GET /v1/compliance/activities`). One boolean column cannot hold every value, because settings for the same product can differ in type.

**Claude Code.** The quick web setup setting arrives as `claude_code_quick_web_setup_enabled`, with boolean or null values. Team memory mode arrives as `claude_code_team_memory_mode` and needs a text column, since it holds one of five strings or null: `"all_org_members"`, `"github_repo"`, `"off"`, `"specific_groups"` or `"unspecified"`. The dashboard stores `"off"`, `"unspecified"` and null as three distinct values.

**Extensions.** A change to the browser extension setting appears as `browser_extension_settings`. Its before and after values are maps or null, so they are saved as JSON without any assumption about their keys. The desktop extension allowlist setting appears as `is_desktop_extension_allowlist_enabled`. Although the name mentions an allowlist, the value is a boolean or null and not a list of extensions.

**Claude Science.** The standalone desktop app reports memory as `claude_science_memory_enabled`, custom connectors as `claude_science_custom_connectors_enabled`, and custom skills as `claude_science_custom_skills_enabled`. Each of the three is boolean or null and fits a nullable boolean column.

**Decision.** Every row keeps `type` together with the raw `previous_value` and `current_value` as JSON. A small table keyed by `type` tells the display layer whether to draw a switch, a named mode or a map.